**Is there a way to push the same MCP servers to everyone in our org who uses Claude Code, so new hires don't have to set them up by hand?**

Yes. Claude Code has a managed setting called `managedMcpServers` for this purpose. An organization lists its MCP servers there, and every Claude Code user gets the same servers from day one, so nobody has to add them individually. The setting provides HTTP or SSE servers, so those are the two kinds to plan around when you decide what goes into the shared set. It is a managed setting, aimed at IT and admins, and the organization is the one that provides the servers to its users.